A game studio's bug-triage worker either exits too early or never exits. It has an agent sort thousands of player reports and needs clear rules for when to stop listening.

For Claude Managed Agents (beta) sessions with workflow runs (background executions of a multi-agent program), the loop stops on `session.status_terminated` and on an `end_turn` idle with no run open. It keeps reading on `requires_action`, and on `end_turn` while a run is open. In this Python SDK loop, `stream` is the event stream and `open_runs` holds the runs created but not yet ended:

```python
for event in stream:
    match event.type:
        case "session.status_idle":
            match event.stop_reason.type:
                case "end_turn":
                    if not open_runs:
                        break
                case "requires_action":
                    pass
                case _:
                    print(f"Session idle: {event.stop_reason.type}")
                    break
        case "session.status_terminated":
            break
```

The last branch only prints, so `budget_reached`, `retries_exhausted` and `refusal` need the studio's own handling. Breaking on `retries_exhausted` can exit even when the server is about to start a new turn by itself.